**`version` on a relative-path marketplace entry**

A plugin entry in Claude Code's `marketplace.json` can declare a `version`, and so can the plugin's own manifest, `plugin.json`. For an entry whose `source` is a relative path, a disagreement between the two is settled in favor of the manifest at install time. `claude plugin validate` reports the mismatch as a Warning on `plugins[i].version`:

```text
Entry declares version "x" but <path>/plugin.json says "y". At install time, plugin.json wins
```